# Code Review: A Follow-up Message in an MCP Sampling Tool Loop

**Context.** An existing Model Context Protocol (MCP) server uses sampling, the feature that lets a server request model completions through the client. The model asked for two tool calls, with the ids `call_123` and `call_456`, and the change under review builds this next message:

```json
{
  "role": "user",
  "content": [
    { "type": "text", "text": "Here are the results:" },
    {
      "type": "tool_result",
      "toolUseId": "call_123",
      "content": [{ "type": "text", "text": "Result 1" }]
    },
    {
      "type": "tool_result",
      "toolUseId": "call_456",
      "content": [{ "type": "text", "text": "Result 2" }]
    }
  ]
}
```

**Blocking: remove the first block.** Once a user message carries a `tool_result`, it MUST carry only tool results. The "Here are the results:" text block makes the whole message invalid, and an image or audio block in that position would do the same.

**Correct: the array of results.** Several results may share one user message as an array of `tool_result` blocks, each with its own `toolUseId`. With the text block deleted, the two remaining blocks form a valid message.

**Correct: the ids and the position.** An assistant message with `ToolUseContent` blocks (`type: "tool_use"`) MUST be followed by a user message consisting entirely of `ToolResultContent` blocks, and no other message may come between them. Every tool use `id` needs a result whose `toolUseId` has the same value. Both ids are covered here. The placement rule also means the introductory sentence cannot be moved into a separate message ahead of the results.

**Follow-up item.** Sampling is deprecated as of protocol version `2026-07-28`. Existing implementations like this one SHOULD migrate to integrating directly with LLM provider APIs, and new ones SHOULD NOT adopt sampling.